**Which identity Claude uses for GitHub operations in a workflow**

Operations that Claude performs on GitHub from a workflow are authenticated as the Claude GitHub App unless you provide a token of your own. Providing one, such as a custom app token, is done through the `github_token` input of the Claude Code GitHub Action, a key under `with:` in the `anthropics/claude-code-action` step. The input isn't required. Passing GitHub's default `GITHUB_TOKEN` there has a side effect: commits made with it start no workflows, CI included.